Every `ClaudeModel` constant compiled into Claude for Foundation Models can produce structured output, that is, a typed `@Generable` value requested with `generating:`. A model ID that isn't compiled in is different, because you declare its capabilities yourself. If structured output is missing from the chosen model's capabilities, a request such as `session.respond(to: prompt, generating: Trip.self)` fails outright, with no quiet fallback. The beta Swift package (iOS, macOS, visionOS and watchOS 27 betas) reports this as `LanguageModelError.unsupportedGenerationGuide`.